**Claude Sonnet 5 and Claude Haiku 5.5: common ground on the way to Claude Sonnet 5.6**

Claude Sonnet 5 and Claude Haiku 5.5 share three extra steps when Messages API code moves to Claude Sonnet 5.6. Both replace forced tool use with `auto` and strict tools. Both replace any advisor the model rejects and expect encrypted advice. Both limit batch requests to 128,000 output tokens. They part ways on conversations: Claude Sonnet 5 replays stored conversations through the account that produced them, and Claude Haiku 5.5 applies system prompt or tool changes in new conversations.